**Q: `command` hook or `--exec-path` on a Claude Code self-hosted runner? And what if I set both?**

Choose by where the script lives. The `command` lifecycle hook suits a setup that keeps all customization in one hooks directory. The `--exec-path` flag suits a wrapper script stored somewhere else:

```bash
claude self-hosted-runner --environment-secret-file /etc/claude/environment-secret --base-dir '<writable-dir>' --exec-path /etc/claude/session-wrapper.sh
```

Both run in place of the runner's normal launch of Claude Code, and both get the same environment. When both are present, the flag takes precedence and the runner ignores the `command` hook, so check for `--exec-path` first if your hook never fires. This applies to self-hosted environments, the public beta on Team and Enterprise plans in which a runner you deploy executes cloud sessions.